**Dockerfile CA lines for a runner behind the Agent Proxy**

These lines make a Claude Code self-hosted runner image trust the certificate authorities (CAs) of the self-hosted Agent Proxy (public beta). Place `interception-ca.crt` and `serving-ca.crt` next to the Dockerfile. For a proxy on a VM, the CA script put them in `/etc/agent-proxy`; copy only those two files from that folder. Add the lines before `ENTRYPOINT` and any `USER` line:

```dockerfile
COPY interception-ca.crt serving-ca.crt /usr/local/share/ca-certificates/agent-proxy/
RUN cd /usr/local/share/ca-certificates/agent-proxy \
 && ! grep -q 'PRIVATE KEY' ./*.crt \
 && (for f in ./*.crt; do [ "$(grep -o -- '---BEGIN' "$f" | wc -l)" = 1 ] || exit 1; done) \
 && chmod 755 . && chmod 644 ./*.crt \
 && update-ca-certificates \
 && cat ./*.crt > /etc/ssl/agent-proxy-cas.pem \
 && chmod 644 /etc/ssl/agent-proxy-cas.pem
ENV NODE_EXTRA_CA_CERTS=/etc/ssl/agent-proxy-cas.pem \
    SSL_CERT_FILE=/etc/ssl/certs/ca-certificates.crt \
    REQUESTS_CA_BUNDLE=/etc/ssl/certs/ca-certificates.crt
```